**Q: Don't I have to stand up SSO and an identity provider before I can test Enterprise Managed Auth at all?**

You don't. Enterprise Managed Auth for Claude connectors has two kinds of identity assertion, the signed JWT that Claude presents to your authorization server: ones issued by the customer's identity provider and ones issued by Claude. Start with Claude-issued assertions, because the test organization needs no SSO, no verified domain, and no identity provider.

What you do need is a Claude organization on a Team or Enterprise plan and an Owner or Primary Owner sign-in. Choose **Claude-issued** under **Identity source** in the auto-connect setup. An organization that signs in through Okta is required only when you move on to testing identity provider-issued assertions.